A solo developer's meeting-notes assistant on Claude Opus 5.5 re-renders its system prompt between requests. He has found the edit, but he has no quality tests for model output and thinks he must build them before touching the code.

He can proceed now. The re-rendered prompt breaks preserved thinking, the requirement that each replayed `thinking` block match the `system` prompt, `tools` and messages that produced it, and a safety fix never waits for an eval. The drop count, meaning how many thinking blocks get dropped for a mismatch, is itself a measurement. Every fix that removes a history edit is safe to propose.

He should state prominently in his migration report that no eval exists. A minimal eval becomes the next step for three kinds of change: replacing a compaction scheme, dropping thinking at a boundary, or changing what Claude is told or trusts.